**One command for a new Claude encryption key**

With a key ring already in place, a single gcloud CLI call produces the Google Cloud KMS key for Claude's customer-managed encryption keys (CMEK), labeled and HSM-protected as Anthropic strongly recommends. A team that chooses software protection instead removes the `--protection-level=hsm` line. Replace `<ORGANIZATION_UUID>` with the lowercase Anthropic organization ID, minus `org_`. The command is `gcloud kms keys create`:

```bash
gcloud kms keys create claude-key \
  --project=acme-prod \
  --location=us-central1 \
  --keyring=claude-ring \
  --purpose=encryption \
  --protection-level=hsm \
  --labels=anthropic-org-<ORGANIZATION_UUID>=true
```